# How to Log Tool Calls in a Claude API Agent, Including Memory Calls

Readable logs show what an agent asked for on each turn. These steps follow the Python research agent in the Claude Cookbook context engineering example (March 20, 2026).

**1. List the tools to cover.** The agent's base custom tools are `search_files` (keyword search of filenames and contents), `read_file` (full document by path) and `record_finding` (a freeform finding). Some runs also have the memory tool, named `memory`, which keeps notes outside the context window.

**2. Summarize each call in one line.** Branch on the tool name and pick the argument that matters.

```python
def _format_tool_arg(name: str, tool_input: dict) -> str:
    if name == "search_files":
        return repr(tool_input.get("query", ""))
    if name == "read_file":
        return tool_input.get("path", "?")
    if name == "record_finding":
        finding = tool_input.get("finding", "")
        preview = finding[:50].replace("\n", " ")
        return f'"{preview}{"..." if len(finding) > 50 else ""}"'
    if name == "memory":
        cmd = tool_input.get("command", "?")
        path = tool_input.get("path", tool_input.get("old_path", ""))
        return f"{cmd} {path}"
    return str(tool_input)[:60]
```

**3. Handle the memory input.** A memory tool call names its operation in the `command` field. For the target, the formatter tries `path` first, falls back to `old_path`, and ends with an empty string if neither exists.

**4. Look for failures in the results.** The example's executor, the function that runs tools by name, does not raise exceptions for bad calls. It returns text as the tool result:

- "Error: '{path}' not found. Available: ..." followed by the valid paths, for a missing file
- "Error: query is required." for an empty search
- "Error: unknown tool '{name}'" for a name it does not recognize

A log that captures only exceptions will miss all three cases.